**Staying inside AWS, which route lets me offer Enterprise Frontier Safeguards on Claude Haiku 5.5?**

Use Claude Platform on AWS, where Enterprise Frontier Safeguards (EFS) for customer traffic lists all models. The other AWS route, Amazon Bedrock (bedrock-runtime), lists just Claude Fable 5.2, Claude Fable 5.1 and Claude Fable 5. Bedrock has no Haiku, Sonnet or Opus model on its EFS list, so Claude Haiku 5.5 isn't covered there.

On both routes, EFS for customer traffic is in beta and works through the Messages API. The feature lets your eligible customers use supported Claude models while you or the customer holds the bucket containing their safety data.